# A Conversation About Cache Writes

*Two engineers are looking at costs for an agent that runs `claude-opus-5-6` through the Python SDK. It uses tool result clearing (`clear_tool_uses_20250919`), part of the Claude API's context editing beta.*

**Ines:** Our cache write costs went up after I lowered `trigger` to 30,000 input tokens.

**Tomas:** The default is 100,000, and clearing begins as soon as the prompt passes whatever threshold you set, in `input_tokens` or `tool_uses`. Each time tool results are cleared, the cached prefix is invalidated and you pay for a cache write.

**Ines:** How do I tell how much each clearing removed?

**Tomas:** Look at `context_management.applied_edits` in the response. It sits at the top level of the message, next to `content` and `usage`, or in the final `message_delta` event if you stream. An entry reads `{"type": "clear_tool_uses_20250919", "cleared_tool_uses": 8, "cleared_input_tokens": 50000}`, meaning eight tool uses and 50,000 input tokens were removed.

**Ines:** Some of mine are tiny.

**Tomas:** Then add `clear_at_least`, for example `{"type": "input_tokens", "value": 5000}`. When the API can't clear that many tokens, it doesn't apply the strategy at all. There's no minimum unless you set one.

**Ines:** Can I measure a configuration without generating a reply?

**Tomas:** The token counting endpoint accepts the same edits. Put your real history in `messages`:

```python
import anthropic

client = anthropic.Anthropic()

response = client.beta.messages.count_tokens(
    model="claude-opus-5-6",
    messages=[{"role": "user", "content": "Continue our conversation..."}],
    betas=["context-management-2025-06-27"],
    context_management={
        "edits": [
            {
                "type": "clear_tool_uses_20250919",
                "trigger": {"type": "input_tokens", "value": 30000},
                "keep": {"type": "tool_uses", "value": 5},
            }
        ]
    },
)
print(response.context_management.original_input_tokens - response.input_tokens)
```

The printed difference, tokens before clearing minus tokens after, is what the edit saves.